**When a site asks for a code or shows a CAPTCHA**

A website may ask for a sign-in code or show a CAPTCHA while Claude is working on it in a task or Code session. In Claude Desktop on third-party (3P), these two cases have different answers. The sign-in code case depends on a setting: Claude can find such codes once the capability is turned on, and not before. For the CAPTCHA case, the option named **Let Claude try** is not offered on 3P.